User activity, summaries, projects, skills, and connectors make up the engagement and adoption endpoints of the Claude Enterprise Analytics API. Each returns a per-day snapshot for the date you specify, with a 1-day lag: a day's data typically appears by about 13:00–13:30 UTC on the following day. Before then, the latest available day is usually 2 days before the current UTC date. The data comes later on days when an upstream data pipeline runs late.